The plain ID `claude-sonnet-5-5` calls Claude Sonnet 5.5 on five platform options: the Claude API, Microsoft Foundry, Claude Platform on AWS, Claude Models on Google Cloud (Google managed), and Claude Models on Google Cloud (Anthropic managed). The two Amazon Bedrock options add a prefix to it. Amazon Bedrock expects `anthropic.claude-sonnet-5-5`, and Amazon Bedrock (bedrock-runtime) expects `global.anthropic.claude-sonnet-5-5`.